The generation budget is a summary that Claude shows before creating Canva designs in the worked example of the social-content-engine skill, from Anthropic's small-business plugin. For the sample business Okonkwo Mechanical it reads:

```
Generation budget for this batch:
  Canva rows:          6
  Candidates per row:  3
  Total designs:       18
  API calls (approx):  ~90
```

Claude then asks whether to proceed. Three candidates (alternative designs) per row is the default, and once the owner accepts, the figure is locked at 3 for the session.